**We already manage our RBAC groups with the Anthropic Terraform provider, and I'd love not to paste group IDs around by hand. Am I right that a membership can just reference the group resource?**

Yes, and the documented example for `anthropic_rbac_group_member` does exactly that. It sets `rbac_group_id` from the `id` of an `anthropic_rbac_group` resource:

```terraform
resource "anthropic_rbac_group_member" "example_rbac_group_member" {
  rbac_group_id = anthropic_rbac_group.example_rbac_group.id
  user_id       = "user_01WxYzAbCdEfGhJkMnPqRsTu"
}
```

The two arguments are filled in differently there. The group comes from the reference `anthropic_rbac_group.example_rbac_group.id`, while `user_id` is a literal string, a sample ID that begins with `user_`.